Two prompt templates sit side by side in a car-repair advice app. One ends with "answer quickly" and handles questions about wiper blades. The other ends with "think very carefully" and handles strange engine noises. The Java developer wrote them to spend less on easy questions and more on hard ones.

The Claude API offers real controls for balancing cost and quality. Adaptive thinking, recommended for Claude 4.6+ models, lets Claude decide when and how much to think. Effort is a level from `LOW` to `MAX`. In the Java SDK the two are combined on one `MessageCreateParams` builder:

```java
MessageCreateParams params = MessageCreateParams.builder()
    .model("claude-opus-5-6")
    .maxTokens(16000L)
    .thinking(ThinkingConfigAdaptive.builder().build())
    .outputConfig(OutputConfig.builder()
        .effort(OutputConfig.Effort.LOW)
        .build())
    .addUserMessage("How often should I replace wiper blades?")
    .build();
```

For the engine-noise path, the app keeps the same `.thinking(...)` call and passes a higher level, such as `HIGH`, inside `.outputConfig(...)`.